**The claude-tag-plugins repository**

Claude Tag is the name for @claude, an agent that a workspace can connect to outside services. The GitHub repository anthropics/claude-tag-plugins supplies those connections for common SaaS (software-as-a-service) products. Every service is packaged as a separate plugin, which lets a workspace connect exactly the services it uses.

The repository lists 19 plugins. Sixteen cover outside services or search: asana, bigquery, confluence, datadog, enterprise-search, google-drive, grafana, hubspot, jira, linear, notion, pagerduty, redshift, salesforce, sentry and snowflake. The remaining three carry the `claude-tag-` prefix: claude-tag-data-viz, claude-tag-oncall and claude-tag-troubleshoot.

All service plugins share one layout:

```
<service>/
├── .claude-plugin/plugin.json   # Manifest
└── skills/<service>-api/
    ├── SKILL.md                 # How to connect and core operations
    ├── references/              # Full endpoint catalog, read on demand
    └── scripts/                 # Executable helpers (where present)
```

The file `plugin.json` is the manifest. `SKILL.md` explains how to connect to the service and describes its core operations. The `references/` folder holds the complete catalog of endpoints, which is read on demand. A `scripts/` folder of executable helpers appears where a plugin has them.

Anthropic maintains the repository, and its status is listed as active. Bug reports and pull requests are welcome, with guidance in CONTRIBUTING.md. The license is Apache License 2.0. Bundled third-party code has its own terms: claude-tag-data-viz includes the JavaScript libraries React, ReactDOM, react-is and Recharts under their original MIT licenses, and the NOTICE file gives full attribution and license text.